Before pointing a bike-share support agent at a recently released Claude model, a developer teaches her company's home-built model proxy to accept it. She wonders whether the agent server, which the company also hosts and which predates the model, needs a matching edit.

It does. Her self-hosted Claude Managed Agents server has `inference.provider` set to `gateway`, meaning model calls go to a model gateway that her team runs. With that provider, a model newer than the server's release must be added to `model_map`. This is the routine step for a gateway, since every model used through one gets added to `model_map`, old or new.

The neighbouring setting `model_id_overrides` is the one for `vertex` and `foundry`, so it isn't what she edits here. Once `model_map` includes the model, she restarts the servers. The agent keeps naming the model by its Claude API ID.